**Finding the source of context growth in a long-running agent**

Before adding context management to a long-running agent on the Claude API, work out what is filling its context window. A long conversational history calls for compression, which compaction provides. Piles of re-fetchable tool output can be dropped, which is the job of tool-result clearing. Knowledge that must survive from one session to the next needs persistence, and the memory tool supplies it. No one of these covers the whole problem. All three were compared in a Claude Cookbook notebook on context engineering dated March 20, 2026.